Fast mode is a Claude Platform option that delivers up to 2.5x higher output speed. The extra speed is billed at premium pricing, and the option is available only on supported models. Fast mode bears on the speed criterion in model selection, which asks how quickly a Claude model needs to respond in a given application.